**Q: I assumed every message to Claude in Slack counts toward our org's Claude Tag spend limit, private DMs included. Is that right?**

Only partly. In Claude Tag (Team and Enterprise plans), a one-to-one DM from someone who has connected a Claude account leaves the organization's usage balance, the funded amount that pays for channel work, untouched. The DM runs on the sender's personal claude.ai account rather than on a channel's setup, and that seat's normal usage limits govern it, so the organization spend limit has no effect on it. The exception is a member who hasn't connected a Claude account: their DM can draw from the usage balance, for a limited time. Group DMs bill to the balance.